# Choosing a permission mode in the Python Agent SDK

The Python Agent SDK (`claude-agent-sdk`) controls tool execution through a permission mode. Its type, `PermissionMode`, is a `Literal` that accepts six strings. Start from what the agent has to do and pick the matching value.

| Your situation | Mode | What it does |
| :- | :- | :- |
| You want ordinary handling | `"default"` | Applies standard permission behavior |
| The agent edits files and you don't want to approve each edit | `"acceptEdits"` | Accepts file edits automatically |
| You want an approach worked out first | `"plan"` | Claude explores and plans |
| Nobody is available to answer a prompt | `"dontAsk"` | Denies any call that would otherwise prompt |
| You want actions screened by a model | `"auto"` | A model classifier reviews actions such as shell commands and network requests |
| You accept running with few checks | `"bypassPermissions"` | Skips most permission checks |

The mode goes in `ClaudeAgentOptions`:

```python
from claude_agent_sdk import ClaudeAgentOptions

options = ClaudeAgentOptions(permission_mode="acceptEdits")
```

Two points affect the choice. First, `"bypassPermissions"` calls for caution, and its name overstates its reach: it bypasses most checks, while some controls stay in force. Second, certain actions are not auto-approved by any of the six modes, and writing an allow rule (a permission rule that approves matching tool calls) does not pre-approve those actions either.

Read `"dontAsk"` carefully as well. The name means that no prompt appears, and the call that would have prompted is refused, not approved.